**The "Frames Look Corrupted" checklist for Zoom raw video**

The Zoom plugin's raw video capture guide gives five checks for garbled frames from the Zoom Windows Meeting SDK:

- The data is handled as YUV420 (I420) and not as RGB.
- The buffer size is `width * height * 1.5` bytes.
- The planes, the three parts of a frame, are written and read in the order Y, U, V.
- The U and V planes are a quarter size each, not half size.
- Rotation is handled correctly.